**Q: Zoom Meeting SDK for Web: API for webinar questions and answers?**

Use the Q&A client from `client.getQAClient()`, as shown in the webinars reference of the Zoom plugin for Claude in Anthropic's knowledge-work-plugins repository. `isQAEnabled()` checks whether Q&A is on, `askQuestion()` posts a question (a second argument of `false` means public), and `getAllQuestions()` lists questions. `answerQuestion(questionId, text)` is for panelists and hosts only. New questions arrive through the `question-created` event and new answers through `answer-created`.

```javascript
const qaClient = client.getQAClient();
const isQAEnabled = qaClient.isQAEnabled();

await qaClient.askQuestion('What is the pricing?', false);  // false = public
await qaClient.answerQuestion(questionId, 'The pricing is...');  // panelist/host only
const questions = qaClient.getAllQuestions();

client.on('question-created', (payload) => {
  console.log('New question:', payload.question.text);
});

client.on('answer-created', (payload) => {
  console.log('Answer:', payload.answer.text);
});
```